Applications built on knowledge bases, technical documentation or datasets work with large document sets, and according to Anthropic they gain particularly from not having to manage file uploads in each request. On the Anthropic API, a document can be uploaded a single time and then referenced again and again across conversations with Claude. The feature that provides this is the Files API, announced on May 22, 2025.